Six months is the default interval between reaffirmations of a legal hold, though each matter can set its own. Once the stored `next_refresh` date is earlier than today, or whenever the user asks, a refresh notice is drafted. The draft draws on re-confirmation language, on custodians being added or removed, and on any scope changes, such as topics that surfaced in discovery or systems newly in play. In Anthropic's claude-for-legal repository, this work belongs to the `--refresh` mode of the litigation-legal plugin's legal-hold skill.